The conference organizers want a PowerPoint file for the talk and a PDF for the handout table. A water-quality scientist made both pieces with Claude and has been thinking about taking screenshots of them.

Exporting is built into Design and Slides, a beta feature of Claude Desktop for Claude for Government. She opens the design or deck and clicks **Export**. On Claude Desktop versions earlier than 19.9903.0, she clicks its title first.

The available formats depend on the type:

- A design exports as a web page (HTML) or a PDF.
- A deck exports as HTML, a PDF, or a PowerPoint file.

Her talk, made as a deck, can go out as PowerPoint, and her handout, made as a design, can go out as a PDF. She needs a mouse or another pointing device to export. The feature requires Claude Desktop 6.6395.0 or later and administrators who have turned it on.